**Getting a conversation summary in Python**

An agent whose conversation is nearing Claude's context window can have `claude-opus-5-5` summarize it through one extra Python call. Pass the full conversation as `history`, and reuse the `system` prompt and `tools` from the agent's usual requests:

```python
summary = client.beta.messages.create(
    model="claude-opus-5-5",
    max_tokens=16000,
    betas=["compact-2026-09-04"],
    system=system,
    tools=tools,
    messages=history,
    compaction={"type": "summarize"},
)
```

This call is the summary request of server-side compaction in the Claude API. The feature is in beta, which is why `betas` lists `compact-2026-09-04`. Use the returned block only if `stop_reason` is `"compaction"`.